Tineo's plugin lets Claude create trips, add or edit itinerary items, invite travel companions and assign travelers to individual plans. A Tineo account is required. The plugin's marketplace listing sets a limit on these actions: "Changes update your Tineo itinerary; they do not book, cancel, or change reservations with travel providers or charge your card."